**Designing a payment tool that doesn't trust its arguments**

Sending funds to whatever payee appears in Claude's tool call leaves the destination open to injected text that Claude may have read in an email or ticket. Addresses and URLs carry the same weakness. For risky steps in a Claude Platform agent, including one with async tools, the values should come from records that you own. Two designs achieve this: have the tool accept an ID and look the value up, or compare the supplied value with a list that you maintain.